A processing activity that a sectoral regime restricts, but that the team's configured notice leaves out, is what gets flagged for regimes such as VPPA, CPNI and DPPA. The comparison is made against whichever notice or consent regime is specific to that regime, and the same approach extends to other sectoral regimes listed in the regulatory footprint. It forms part of the sweep in policy-monitor, a skill of the privacy-legal plugin in Anthropic's claude-for-legal repository on GitHub.